Tomás maintains an internal Python dashboard that shows the settings of each Workspace in his company's Anthropic organization. The dashboard turns raw values into readable labels from a fixed list he wrote himself. While updating that list, he finds a storage value that is simply the word "none" and wonders whether it means the setting is missing.

It is a deliberate value. Version 2.23.0 of the Anthropic Python SDK, released on 2026-12-18, added `none` to a Workspace's `safeguards_storage`, and the value is there for zero data retention. Tomás should add `none` to his list of `safeguards_storage` values and label it as zero data retention, rather than treating it as an empty field. The SDK release to upgrade to for that value is 2.23.0 or later.